**Decision Record: How a Second Browser Tab Joins a Claude Managed Agents Session**

*Context.* A Python backend opens one SSE stream per browser tab on a Claude Managed Agents session (beta). A user may open a second tab midway through a reply. The first tab already shows live previews, meaning `event_start` and `event_delta` events that carry assistant text before the buffered `agent.message` is emitted.

*Rejected option: rely on the first tab's opt-in.* The `event_deltas[]` setting belongs to a connection, not to the session. Only a connection that opted in receives deltas, and only while it stays open.

*Rejected option: rebuild the partial text from history.* Preview events are never stored. They are missing from the session's event list and from every thread's history, and there is no way to ask for missed deltas again.

*Rejected option: wait for the stream to catch the tab up.* The stream replays neither past events nor the current state.

*Decision.* Each tab gets its own opted-in stream, followed by a history fetch:

```python
stream = client.beta.sessions.events.stream(
    session_id=session.id,
    event_deltas=["agent.message"],
)
history = client.beta.sessions.events.list(session_id=session.id)
```

The list call reads the paginated `GET /v1/sessions/{id}/events`, which holds the full history. The backend renders history first, skipping entries without `processed_at` because they are still queued, and then reads the stream, deduplicating by event ID.

*Consequences.* A tab that connects after a model request has started receives no deltas for that event, so the reply in progress appears there only as a buffered message. The same code serves reconnects, where the history fetch returns buffered events emitted during the gap.